**Why the proxy sees IP addresses from a Claude apps gateway**

A forward proxy configured through `HTTPS_PROXY` receives `CONNECT` requests for IP addresses from a Claude apps gateway because, for some traffic, the gateway first resolves the name itself and checks the result. Turning on proxy-only egress, the v2.1.277-or-later mode that skips local resolution, changes those requests to hostnames. The traffic concerned is inference to `provider: anthropic` upstreams, Workload Identity Federation token exchange, and exports to `telemetry.forward_to`. Under the default behavior, putting the telemetry collector in `NO_PROXY` bypasses the proxy for it.